The highest-leverage improvement opportunities in a funnel are its biggest drop-off points, according to the metrics-review skill in Anthropic's knowledge-work-plugins repository. Finding them starts with laying out the whole funnel and measuring every step. The skill also breaks the numbers down by source, plan and user type, and follows them over time as the experience changes. These four practices make up its guidance on how to use conversion, the share of users who pass from one stage to the next.